Someone who wants to reach Remote's expense, time-off, contractor, payroll or HR tools without leaving Claude Code can do so by way of the Remote MCP server. The plugin that provides this access is named Remote.com, and it appears among the plugins in the Claude marketplace on claude.com, where the listing offers an "Add to Claude" link.